`us.anthropic.claude-sonnet-5-5` is an example of an inference profile ID, the kind of value an agent's model takes when the Anthropic Terraform provider (beta) runs with `platform = "bedrock"` for Claude Managed Agents on Amazon Bedrock. Memory has its own requirement on that platform. For the agent to use a memory store, its `tools` must contain this entry, keyed by type:

```hcl
{ memory_toolset_20261030 = {} }
```